# FAQ: a team's first week with Claude Code on GitHub Enterprise Server

These answers are for teams on a Team or Enterprise plan whose repositories are on GitHub Enterprise Server (GHES), a self-managed GitHub instance.

**Do we begin with `/install-github-app`?**
No. That command serves github.com only. On GHES the equivalent step is the admin setup flow on claude.ai, where an Owner connects the instance.

**Can Claude still run in GitHub Actions?**
Yes, with manual setup. Take the example workflow at `examples/claude.yml` in the `anthropics/claude-code-action` repository and adapt it for your instance.

**We rely on the GitHub MCP server. What replaces it?**
That server does not work with GHES. For sessions on your own machine, log the `gh` CLI in to your host, substituting your hostname:

```bash
gh auth login --hostname github.example.com
```

After that, Claude can use `gh` commands on that machine.

**My cloud session stopped with "Authentication failed while accessing the repository". What should I do?**
Your personal GitHub Enterprise account may not be connected yet. Connect it through the repository picker on claude.ai/code, and then begin a new session.

**`claude --cloud` reports a clone error. Who can help?**
An Owner of your Claude organization. Ask them to confirm that admin setup is complete and that its GitHub App is installed on the repository in question. They should also compare the hostname shown in **Organization settings > Git providers** with the hostname in your git remote, since the two must match.